Tracing how a skill version came about, and how it scored, needs its identifier, its ancestor and its grading outcome. The skill-creator plugin from Anthropic's anthropics/claude-plugins-official repository keeps these as `version`, `parent`, `expectation_pass_rate` and `grading_result`, with `is_current_best` flagging the leader. In the documented example, v1 derives from v0 and v0, the baseline, has `parent` set to `null`. Such records are the entries of `iterations` in `history.json`.

```json
{
  "version": "v1",
  "parent": "v0",
  "expectation_pass_rate": 0.75,
  "grading_result": "won",
  "is_current_best": false
}
```